**What goes away when I delete a Managed Agents session?**

I'm writing a teardown script for Claude Managed Agents. If I delete the session, is everything connected to it gone, including my uploads? And are the reports the agent generated safe?

**Answer:** You have it roughly backwards. In Claude Managed Agents (beta), files that the session produced are deleted along with it, so download the generated reports you want before deleting.

These resources survive the session's deletion:

- Files you uploaded
- Memory stores
- Vaults

Each needs its own delete if you want it removed. A full teardown therefore downloads the outputs worth keeping, deletes the session, and then separately deletes any uploads, memory stores, and vaults that you no longer need.